# Worked example: adding to an oversized repository list after a rename

An administrator filled a Claude Tag Bundle's write access list in claude.ai until it held 1,040 entries. A Bundle grants access such as GitHub repositories, and a developer now manages this one through the Claude Tag API, a beta for Claude Enterprise organizations (header `experimental-claude-tag-2026-10-21`).

**The size.** Reading 1,040 entries works, as does sending them back or removing some. Adding one without trimming returns `400` with `repository_limit_exceeded`. The request that adds must also bring the list down to 1,000 distinct entries. An `owner/*` entry counts as one of those 1,000. The Bundle's other limits (32 GitHub organizations and personal accounts, 5,000 individually named write repositories and 5,000 read-only repositories per organization or account) also count access that reads don't list.

**The rename.** Meanwhile `acme/api` became `acme/api-v1`, and a new repository took `acme/api`. The developer first sends a request that removes entries, and in this organization it updates the stored names. The Bundle now stores `acme/api-v1`.

**The mistake.** The next request comes from an old file containing `acme/api` but not `acme/api-v1`. The developer is allowed to add the new repository, so the API accepts the former name: the new `acme/api` gains write access and `acme/api-v1` is removed.

A list change after the rename is one of five routes to acceptance when something else holds the name and you may add it. The others are sending the current name alongside it, sending the middle name after two renames with no stored-name update between, naming a deleted or transferred repository, and sending `owner/*` after another connected GitHub organization took the name. Building the request from a fresh Get Bundle Repositories read would have supplied `acme/api-v1`.